Faster development is one of the results that Anthropic's customer story lists for Legora, a company that builds AI-powered tools for law firms and in-house legal teams. Legora already relied on Claude within the platform that its customers use, and it now applies an Anthropic product to building software as well. The tool it uses to speed up that development work is Claude Code.